Before spending anything on tests, a developer who tags library catalog records with the Claude API wants a picture of where the cheapest good-enough setup is likely to be. So far she has only an unordered list of options.

The layout for a model × effort staircase walk gives her that picture. Rows are Claude model tiers ordered by capability. Columns are effort notches from low to high. Each cell is one model at one effort level, scored on her eval.

She also writes down a quality floor in advance, the minimum score she will accept. Because quality rises weakly along both axes, the cells that clear this pre-registered floor form an upper-right region. Cost rises with effort inside each row, so the cheapest acceptable cell sits near that region's lower-left boundary. The walk starts at the top-left corner and traces that boundary.